Priya leads a four-person team at a logistics startup, and she has been asked to sketch a new service for tracking shipments. She wants Claude to help her plan the architecture and to weigh a few choices that the team has already argued over.

The system-design skill is meant for this. It belongs to the Engineering plugin in Anthropic's GitHub repository anthropics/knowledge-work-plugins, in the file `engineering/skills/system-design/SKILL.md`. The skill helps design systems, services and architectures, and it helps evaluate architectural decisions, which covers both of Priya's needs.

The Engineering plugin is designed primarily for Cowork, Anthropic's agentic desktop application, and it also works in Claude Code. Priya can install it with these two commands:

```bash
claude plugin marketplace add anthropics/knowledge-work-plugins
claude plugin install engineering@knowledge-work-plugins
```